**Q: Honestly, I can't guess ahead of time how much reasoning a user's prompt will need. Can Claude work that out for itself? I'm on the Java SDK.**

Yes, and that is what adaptive thinking does: Claude chooses dynamically whether to think on a request and how much. It is the recommended mode for Claude 4.6+ models, meaning Fable / Mythos 5/5.1/5.2, Opus 4.6+ and Sonnet 4.6+.

In Java, build a `ThinkingConfigAdaptive` from `com.anthropic.models.messages` and hand it to `.thinking(...)` as it is. The request builder has an overload that accepts this type directly, so you never wrap it in a union object yourself.

```java
MessageCreateParams params = MessageCreateParams.builder()
    .model("claude-opus-5-6")
    .maxTokens(16000L)
    .thinking(ThinkingConfigAdaptive.builder().build())
    .addUserMessage(userPrompt)
    .build();
```